In TypeScript code that talks to Claude Platform, the token field keeps its snake_case spelling, `max_tokens`, inside the request object. The snippet below asks Claude Opus 5.6 a question through the Messages API, awaits the result, and logs `message.content`, where the reply is found.

```typescript
import Anthropic from "@anthropic-ai/sdk";

const client = new Anthropic();
const message = await client.messages.create({
  model: "claude-opus-5-6",
  max_tokens: 1024,
  messages: [{ role: "user", content: "Write a haiku about rain" }]
});
console.log(message.content);
```

Running `npm install @anthropic-ai/sdk` supplies the imported package, which is the Anthropic TypeScript SDK.